A consultancy builds onboarding assistants that answer new hires' questions from an employee handbook. One client buys Claude directly, another goes through AWS, a third through Google Cloud, and a fourth through Microsoft. The lead engineer wants one store-once approach that she can count on for all four.

The Files API, which stores a file once and lets Messages requests refer to it by `file_id`, has stable status on four platforms:

- Claude API
- Claude Platform on AWS
- Claude Models on Google Cloud (Anthropic managed)
- Microsoft Foundry (hosted on Anthropic)

The qualifiers in those names matter, so she confirms that each client uses exactly that offering. Access control also varies. On Claude Platform on AWS and on Claude Models on Google Cloud (Anthropic managed), the cloud provider's IAM controls access to workspaces, which she reviews before relying on workspaces to separate clients' files.